A wedding photography studio connects its calendar service to a scheduling agent and writes "only check availability" in the system prompt. The developer then notices that the agent can also cancel bookings and run shell commands, although she never asked for either.

On Claude Managed Agents (beta), both kinds of toolset begin fully switched on. The `agent_toolset_20260401` entry enables all eight built-in tools, and an MCP toolset enables every tool that its server exposes.

The remedy is the same for each. Set `default_config.enabled` to `false` (spelled `defaultConfig.enabled` in Java and PHP, `DefaultConfig.Enabled` in C# and Go), then enable the needed tools by name. For the calendar's MCP toolset, this also keeps tools off that the server adds later. If an old MCP server is still attached and the agent does not use it, she should remove it.